# Code review: a Claude Code managed plugin policy

An administrator submitted this draft of Claude Code managed settings, the organization-wide policy, for review. The team's marketplace declares `"name": "acme-tools"` in its `marketplace.json`.

```json
{
  "extraKnownMarketplaces": {
    "tools": {
      "source": { "source": "github", "repo": "acme/acme-tools" }
    }
  },
  "enabledPlugins": {
    "code-formatter": true,
    "deploy-helper@acme-tools": false
  }
}
```

**Marketplace key.** Rename `tools` to `acme-tools`. An `extraKnownMarketplaces` entry is keyed by the `name` that the marketplace gives itself. The nested `source` object is correct as written.

**Plugin identifier.** `code-formatter` needs the form `plugin-name@marketplace-name`, which here is `code-formatter@acme-tools`.

**The `false` value.** Confirm the intent. In managed `enabledPlugins`, `false` blocks `deploy-helper` at every scope and also removes it from the marketplace listing that users see.

**Updates.** A colleague's lower-precedence settings contain an `acme-tools` entry with `"autoUpdate": true`. That field won't carry over, because a managed entry replaces a same-name entry without merging fields. State the choice here: `true` keeps the marketplace and its plugins refreshing in the background, and `false` stops that.

**Official marketplace.** The request also asked for Anthropic's `claude-plugins-official` to be registered everywhere. Setting any `name@claude-plugins-official` plugin to `true` would declare that marketplace with no further entry. This draft enables none of its plugins, so it needs an explicit `extraKnownMarketplaces` entry, which is still to be added.

The revised team portion:

```json
{
  "extraKnownMarketplaces": {
    "acme-tools": {
      "source": { "source": "github", "repo": "acme/acme-tools" },
      "autoUpdate": true
    }
  },
  "enabledPlugins": {
    "code-formatter@acme-tools": true,
    "deploy-helper@acme-tools": false
  }
}
```